**`client.Beta.Bedrock.Sessions.Events.StreamEvents`**

`client.Beta.Bedrock.Sessions.Events.StreamEvents` streams the events of a session from GET /v1/sessions/{session_id}/events/stream. This beta method of the Anthropic Go SDK takes the context, a `sessionID` string and `anthropic.BetaBedrockSessionEventStreamParams`. Its signature has exactly one return value, `*ssestream.Stream[anthropic.BetaManagedAgentsStreamBedrockSessionEventsUnion]`, and no separate `error` follows it, unlike `List` and `Send` on the same resource.

```go
client.Beta.Bedrock.Sessions.Events.StreamEvents(ctx context.Context, sessionID string, params anthropic.BetaBedrockSessionEventStreamParams) *ssestream.Stream[anthropic.BetaManagedAgentsStreamBedrockSessionEventsUnion]
```